`ServiceAccount` and `Pod` manifests each carry half of the Kubernetes configuration for Entra Workload Identity on Azure Kubernetes Service (AKS), used for Claude API authentication. The account is annotated with the managed identity's client ID. The pod is labeled and runs as that account.

```yaml
apiVersion: v1
kind: ServiceAccount
metadata:
  name: claude-inference
  namespace: inference
  annotations:
    azure.workload.identity/client-id: <IDENTITY_CLIENT_ID>
---
apiVersion: v1
kind: Pod
metadata:
  name: inference-worker
  namespace: inference
  labels:
    azure.workload.identity/use: "true"
spec:
  serviceAccountName: claude-inference
  containers:
    - name: app
      image: your-registry/inference-worker:latest
```

The `azure-workload-identity` webhook then injects `AZURE_FEDERATED_TOKEN_FILE`, `AZURE_CLIENT_ID` and `AZURE_TENANT_ID`.